**Code review: waiting for a Claude message batch in Python**

A pull request adds a progress report for a batch submitted to the Message Batches API, which handles groups of Messages requests asynchronously. The script uses the Anthropic Python SDK (installed with `pip install anthropic`), and `response` is the object returned when the batch was created.

```python
import anthropic
client = anthropic.Anthropic()
MODEL_NAME = "claude-sonnet-5-5"

batch = client.beta.messages.batches.retrieve(response.id)
print(batch.request_counts.succeeded)
```

**Comment 1: one check is not enough.** Calling `client.beta.messages.batches.retrieve` is the right way to see a batch's current state, but this code calls it once and never reads `processing_status`. The Claude Cookbook's batch processing tutorial (October 8, 2024) polls instead, meaning it asks repeatedly until the status is `ended`.

**Comment 2: add `import time`.** The tutorial's setup imports `time` alongside `anthropic`, and its loop sleeps between checks, 5 seconds by default.

**Comment 3: report every count.** Printing only `succeeded` hides the other states. The `request_counts` object has five fields: `succeeded`, `errored`, `processing`, `canceled` and `expired`.

Suggested revision, using the same beta namespace:

```python
import time

def monitor_batch(batch_id, polling_interval=5):
    while True:
        batch_update = client.beta.messages.batches.retrieve(batch_id)
        if batch_update.processing_status == "ended":
            return batch_update
        time.sleep(polling_interval)

batch_result = monitor_batch(response.id)
counts = batch_result.request_counts
print(counts.succeeded, counts.errored, counts.processing,
      counts.canceled, counts.expired)
```

The function returns the ended batch, so the counts printed afterward describe finished work. For the tutorial's four-request batch, they were 4 succeeded and 0 in each other state.